**Adding sources to a Claude Tag weekly digest routine**

A Claude Tag weekly digest routine is the scheduled job that has Claude post a team's status summary. It starts out reading the channel's threads and the tickets and pull requests linked in them. More sources can be added later by sending another message. Two examples are a second channel and the week's merged pull requests. The list of sources therefore does not have to be complete when the routine is first set up.